**Q: Before I rely on my OpenTelemetry destination in the Claude API, can I make the API send it something so I can check the connection? What exactly would arrive?**

The Telemetry Destinations endpoints include a test call for this:

```
POST /v1/organizations/telemetry_destinations/{destination_id}/test
```

The Claude API sends one test span, named `anthropic.test`, to the destination, using the headers registered for that destination. The span is sent once and without retries, so a failed attempt is not repeated. The endpoint then reports the destination's answer back to you. On the receiving side, `anthropic.test` is the span name to look for.